**What's inside `poll_status` on a federation issuer?**

I'd like to show it on an internal dashboard, so I need the exact keys that the Claude API returns.

**Answer:** On a federation issuer (a registered external OIDC identity provider), `poll_status` contains three fields: `consecutive_failures`, `last_fetched_at` and `next_poll_at`. The example response shows them like this:

```json
"poll_status": {
  "consecutive_failures": 0,
  "last_fetched_at": "2019-12-27T18:11:19.117Z",
  "next_poll_at": "2019-12-27T18:11:19.117Z"
}
```

It's part of the `BetaFederationIssuer` object from the beta endpoint `GET /v1/organizations/federation_issuers/{federation_issuer_id}`. Your dashboard must authenticate with an `org:admin`-scoped OAuth access token, as Admin API keys are not accepted.